A logistics company uses Claude in Slack to answer questions about shipments, and its platform team wants a dashboard showing which carrier sites Claude is allowed to reach. The developer building it needs to know whether a logged change shows the old configuration or the new one.

The Claude Tag Activity Feed answers this. Claude Tag's API is in beta and available only to Claude Enterprise organizations. In feed event names, a proxy rule is either a domain entry or the hosts and paths that get a Bundle credential. `ccr_agent_proxy_rule_created` is recorded when a domain entry is added, and `ccr_agent_proxy_rule_updated` when one changes. Both events describe the domain entry as it is after the change. The dashboard should therefore treat the values in each event as the resulting state. Changes are recorded only while the Compliance API is on for the organization.